Thirty days of data retention was a condition of use for two Claude Platform models released on November 9, 2026. The requirement meant that they were unavailable under zero data retention, unless Anthropic expressly authorized it. It applied equally to both models in that launch, Claude Fable 5.2 (`claude-fable-5-2`) and Claude Mythos 5.2 (`claude-mythos-5-2`).